**Q: A bunch of my leads have no company listed, and I've got Clay hooked up. Will the call list quietly burn my credits looking them up? What if I say no?**

A: You get asked first. In the `call-list` skill of Anthropic's Small Business plugin, enrichment through a connected Apollo or Clay supplies company fit for leads with no company on file. That lookup is metered, so `lead-triage`, the skill that scores the leads, asks once about the credit cost, and `call-list` tells Claude to pass the question to you rather than answer it. If you decline the spend, or if the lead-data connector is unreachable, company fit stays flat for those leads. The output must then say so instead of presenting the order as fit-ranked.